**`conversation_id` in the `open_telemetry` option**

`conversation_id` is a key of the Anthropic Python SDK's `open_telemetry` option. Its value lands in the span attribute `gen_ai.conversation.id`. Give every request in a multi-turn conversation the same ID so that your observability backend can group them.

```python
conversation = client.with_options(
    open_telemetry={**client.open_telemetry, "conversation_id": "conv_sky_0001"}
)
```

The ID is exported even in `metadata_only` mode, the content mode that omits prompts and responses, so don't put user data in it. OpenTelemetry tracing in the SDK is in beta, and attribute names can change.